Gareth is the Slack admin at a property management company. The operations director, who is the Owner of the company's Claude Team organization, messages him: "Can you put Claude in our Slack? I probably don't have the rights."

The director is setting up Claude Tag, which brings Claude into Slack channels on Team and Enterprise plans, and its first task is installing the Claude app for Slack. In most workspaces only a Slack admin can install the app, which is why the job falls to Gareth.

He opens the Slack Marketplace listing at claude.com/claude-for-slack, clicks **Add to Slack**, and approves the permissions. The **Add the Claude app** button on the setup page at `claude.ai/admin-settings/claude-tag` opens the same listing. If the company's Slack were on Enterprise Grid, installing would take two Slack actions.